**I'm picking names for the routes on our Claude Enterprise MCP tunnel and got curious. Do those names leave our network, and does anything else about the install go with them?**

Yes, they leave. When the tunnel client, the component in your network that opens the outbound connection, connects, it sends Anthropic this data:

- The tunnel ID
- The names you gave your routes, such as `docs`
- The version of the tunnel client and the version of the proxy
- The chart version, if you deploy with Helm

A Docker Compose deployment therefore reports the first three items, and a Helm deployment reports all four. Choose route names on the understanding that Anthropic receives them as you wrote them.